An operations engineer puts a demo chat app behind a proxy so colleagues can try it. They report that nothing moves while the agent works, and then every tool call and message shows up in one lump at the end.

The app is the road trip planner quickstart from anthropics/claude-quickstarts. It renders a Claude Managed Agents turn from the session's SSE (server-sent events) stream, where tool calls, results, retries and usage all travel as they happen. According to the quickstart, events that arrive only in end-of-turn bursts mean a proxy is buffering the SSE response.

Its advice is to use `next dev` directly on localhost first. The quickstart's own run step starts the app this way, at http://localhost:3000:

```bash
npm run dev
```